A freelance consultant named Wen moves between rankings work in the morning, a dentist's local listing at noon and a Google Ads account in the afternoon. She has the SearchAtlas Toolkit plugin from the Claude marketplace and asks where the basic guidance lives that applies across all of those jobs.

That guidance is in `using-searchatlas`, the skill included in the plugin. It holds the foundational routing rules, the golden rules and a parameter reference for the SearchAtlas toolkit. The skill's description says to use it whenever the user works on tasks such as SEO, Google Business Profile (GBP), PPC / Google Ads or content generation. Wen's rankings, listing and ads jobs each match one of those named areas, so the same skill covers her whole day.